**What project metadata the Compliance API provides**

For every project it lists, Anthropic's Compliance API reports an identifier (`id`), a name (`name`), three timestamps (`created_at`, `updated_at`, `deleted_at`), a claude.ai link that may be null (`href`), two booleans (`is_coordinated`, `is_private`) and the creator (`user`). The owning organization appears as `organization_uuid` and also as a tagged ID in `organization_id`, which is deprecated. All of these come from List projects, `GET /v1/compliance/apps/projects`.